**Glossary for Linked billing on Claude Platform (beta, Claude API)**

**Linked billing.** A way for a product to have Claude API requests billed to a customer's own Claude organization.

**OAuth app.** What the customer approves, a single time. Before it can link or bill anyone, it needs client authentication, an operator service account and a default workspace.

**Client ID and redirect URI.** Two values belonging to the app. Developers find both on the app's page in the Claude Console.

**User profile.** The developer's record for one customer. Its ID, such as `uprof_01HV9Z`, travels on each request that bills the customer and tells Anthropic who pays.

**Connection.** The result of an approval. It joins the customer's Claude organization to one of the developer's user profiles.

**Operator service account.** The developer's own identity for billed traffic. After approval, the back end calls the Claude API as this account and names the customer's profile. The sender is the developer, and the profile determines the payer.

**Client assertion.** The credential for requests to `auth.claude.com`. It is a JWT that the developer's identity provider issues for the app's **Expected audience**.

**`CLIENT_ASSERTION_FILE`.** The variable through which Anthropic's samples locate the file that holds the client assertion. They read the file afresh for each request, since the JWT inside rotates. Some samples take the JWT in place of `YOUR_CLIENT_ASSERTION_JWT` instead.